On his first day helping with an open-source Go library, a computer science student has cloned the code and wants a working build before he changes anything. The library is the Anthropic SDK for Go, in the anthropics/anthropic-sdk-go repository on GitHub.

CONTRIBUTING.md in that repository gives two commands, run in this order:

```sh
$ ./scripts/bootstrap
$ ./scripts/lint
```

Together, `./scripts/bootstrap` and `./scripts/lint` install all the required dependencies and build the SDK. The student also has another option for the toolchain: the guide says that Go 1.25+ can be installed manually, and it links to the instructions at go.dev/doc/install.